**Q: Does it really matter which "anthropic" provider I pick for Terraform? If the resource names look right, isn't one as good as another?**

**A:** It matters, because a Terraform provider runs with your credentials. Installing a look-alike means letting it act with the access you gave Terraform. Anthropic has exactly one official provider, and its source address is `anthropics/anthropic`. Note the "s" in the namespace. Reject anything else, however similar the name is, and check the `source` line when you review a change:

```hcl
terraform {
  required_providers {
    anthropic = {
      source = "anthropics/anthropic"
    }
  }
}
```

The root module also adds a `version` to that entry. The official provider is in beta, and its code lives in the `anthropics/terraform-provider-anthropic` repository on GitHub.